**What does `slack_channel_set_up_settings_conflict` mean for state? I thought a conflict response always left things untouched.**

Usually it does: after a `409`, the Claude Tag API (beta) has made none of the changes that you requested. The code you saw marks one of two exceptions. A Set Up Slack Channel request might have set the channel up despite the `409`, and in that case it returns `slack_channel_set_up_settings_conflict`.

The second exception involves a channel that is shared across workspaces of a Slack Enterprise Grid. If your request changed that channel's reply mode, the new mode might have taken effect even though the status was `409`. Read the channel to find out which mode it now has.